**Trusted access network level in Claude Tag**

Trusted access is the network level at which Claude Tag's environment layer starts. It covers a documented set of package registries and developer hosts. The environment is one of the things that can permit a request from Claude Tag's sandbox, alongside connection rules and domain entries. More permissive levels exist, including Full access, which allows any domain. Claude Tag is Claude working in Slack channels, and it needs a Team or Enterprise plan.